`issuer_id`, `target`, `workspace_id`, `oauth_scope` and `token_lifetime_seconds` are the fields that accompany `name` and `match` in the example Anthropic federation rule for an Azure managed identity. `issuer_id` refers to the federation issuer for the Microsoft Entra tenant, `target` names the service account, and `token_lifetime_seconds` is the lifetime of the Anthropic access token returned by the exchange.

```json
{
  "issuer_id": "fdis_...",
  "target": {
    "type": "service_account",
    "service_account_id": "svac_..."
  },
  "workspace_id": "wrkspc_...",
  "oauth_scope": "workspace:developer",
  "token_lifetime_seconds": 600
}
```